The auth step of the Zoom plugin's Video SDK triage intake, headed "Auth (Signature/JWT)", contains two checks for Zoom Video SDK authentication. One is to confirm that the signature/JWT, the token used for authentication, is generated server-side. The other applies if joins fail: confirm the token's expiry and look for clock skew. This is the third of five steps in the reference, which ships with the partner-built Zoom plugin for Claude.